# Config review: keeping a 1M auto-compact window across an organization in Claude Code

An admin proposes this managed settings change so that Claude Code waits for the full 1M window, rather than the 400K default on current native 1M models, before compacting conversations:

```json
{
  "modelSettings": {
    "claude-opus-5-5": { "autoCompactWindow": 1000000 }
  }
}
```

**Comment 1: coverage.** The entry is keyed to one model version. Add a `modelSettings` entry for each 1M model version the organization uses.

**Comment 2: it is not a lock.** The managed entry replaces the size a developer saved for that model, but a developer can still override it with the `--autocompact` flag or the `CLAUDE_CODE_AUTO_COMPACT_WINDOW` environment variable.

**Comment 3: Desktop computers.** Some target computers run the Desktop app and have no managed settings yet. For those, also set `parentSettingsBehavior` to `"merge"` so that Desktop's own policy still applies:

```json
{
  "parentSettingsBehavior": "merge",
  "modelSettings": {
    "claude-opus-5-5": { "autoCompactWindow": 1000000 }
  }
}
```

**Comment 4: WSL.** Desktop turns off WSL sessions on managed devices. If Desktop users on Windows work in WSL, allow WSL sessions as part of this rollout.

**Comment 5: idle conversations.** A conversation left idle can still compact below 1M. If that is unwanted, turn off idle compaction, which the `idleCompaction` setting controls.

**Comment 6: testing.** Seeing 1M in a test does not prove that the entry took effect. On a current native 1M model, the default is already 1M in Desktop scheduled tasks, cloud scheduled tasks, self-hosted environment sessions, and Claude Code versions before v2.1.334. For a local Desktop session, check the Code tab's Claude Code version, since it can differ from the terminal's. To compact sooner in those cases, update an older Claude Code or set a smaller window.